Monday's win rate was 58% and Thursday's was 64%, but the developer of a Claude-powered workout planner cannot say whether the Thursday prompt is really better. His script reruns the original prompt each time to produce fresh plans to compare against.

He is hillclimbing, which means improving a variant round by round against an eval, and his eval is pairwise: a judge picks the better of two outputs. Regenerating the reference side makes "win rate" silently change meaning between rounds, because the opponent is different each time.

The fix is to freeze the reference at the start. The baseline's outputs are saved to disk once, one artifact per case, at a path such as:

```
baseline/ref/<id>.html
```

Every later variant still produces fresh output, and the judge compares it with those frozen files. The reference is never regenerated, so the win rates from different rounds are measured against the same plans.